Knowing that gift records sit in a donor database is different from being able to read them. In Claude for Nonprofits on Claude Cowork, two separate pieces cover those needs: a connector gives Claude access to open a record, while the location comes from the map that the /where-things-live skill builds. For that reason, a nonprofit should connect the mapped tools that have a connector available. An unknown location doesn't block the setup either, since Claude offers to search the tools already connected and the map can be revised later.